**Work that runs while nobody is watching in Claude Code**

Claude Code 2.1.319, released on November 6, 2026, changed several behaviors that matter when a session carries on without a person at the keyboard.

The first concerns MCP tasks. An MCP server can run a tool call as a task. The release added terminal support for this case: Claude Code moves the call to the background right away and tells Claude the result when the task finishes. A developer who prefers the call to block can set the `CLAUDE_CODE_DISABLE_MCP_TASK_BACKGROUND` environment variable, which arrived in the same version and makes Claude Code wait for the task inside its tool call.

Permission prompts are another place where unattended work stalls. The release introduced the `permissions.denyInsteadOfPrompting` setting, under which a tool call that would wait on a prompt is denied and the turn continues. The setting covers terminal sessions, subagents and teammates. It does not approve the call, so the turn goes on without that action.

Finished subagents also became easier to reach. The `/tasks` command gained a row called "Earlier in this session", which lists subagents that have completed. A user can reopen one and send it a message even after it has left the list or after a restart.

Cloud sessions carry a limit that affects `/loop`. There, the loop's timer stops with the session's container. Version 2.1.319 added a note stating this to `/loop` confirmations in cloud sessions, together with an offer of a loop that survives.